The six ethical tensions in the ethics lesson of AI Fluency for K-12 Educators, a Claude Academy course, are dependency, de-socialization, bias, student agency, equity of access and environmental impact. Educators are not asked to address all six. Thinking about their role and the students they serve, they choose one or two that feel most important or most unresolved right now, or pick a different concern of their own. They then jot a quick note on why it matters in their context.